The founder of a language-learning app runs his company's Claude work through a Claude Platform (Claude Console) organization. He has read that admins can cap each colleague's spending programmatically and field their requests for more, and he plans a weekend script to do that for his five engineers.

The capability he read about is the Spend Limits API, which sets per-member limits and handles requests to raise them. It is available only to organizations on a Claude Enterprise plan. Claude Platform (Claude Console) organizations cannot use it, so his script has nothing to call for his current organization.

Before writing code against paths such as `GET /v1/organizations/spend_limits/effective`, a developer should confirm the organization type. A Claude Enterprise organization qualifies, and a Claude Console organization does not.